Grace administers Google Cloud for a museum. During rollout of Claude in PowerPoint she created a Google sign-in client, and now a teammate asks where its secret ends up, given that sign-in lands on an Anthropic page.

In the Claude for Microsoft 365 add-ins on the Vertex AI direct path, Google sign-in returns a one-time authorization code. Redeeming that code for an access token requires the `client_secret` of the Google OAuth client that the organization created during setup, which is the client Grace made.

The secret is provisioned into the add-in's configuration on each user's machine. It is sent to one destination, `oauth2.googleapis.com`, during token exchange. Anthropic does not have the value. So although the code appears in the URL of `pivot.claude.ai/auth/callback`, that page lacks the secret that Google's token endpoint demands. MCP connector authorization protects its code differently, with a PKCE (Proof Key for Code Exchange) verifier.